The shopify-embedded-forms skill in the Shopify Sales & CRO Skills - Automations.app plugin, which is listed in the Claude marketplace, improves an embedded signup form or drafts one. The form is tied to a verified Shopify storefront page. The skill is used for form placement, field reduction, opt-in copy, accessibility and measuring signup quality.